**Worked example: one external storage entry, method by method (Anthropic Go SDK)**

A Go developer is writing an admin tool with anthropic-sdk-go and wants to exercise every method of the beta service `client.Beta.Organization.ExternalStorage`, which manages the organization's external storage. The service has six methods: `New`, `List`, `Get`, `Update`, `Delete` and `Activate`. The params variables below are values the tool has already built.

```go
es := client.Beta.Organization.ExternalStorage

created, err := es.New(ctx, newParams)
page, err := es.List(ctx, listParams)
current, err := es.Get(ctx, externalStorageID, getQuery)
updated, err := es.Update(ctx, externalStorageID, updateParams)
active, err := es.Activate(ctx, externalStorageID, activateBody)
deleted, err := es.Delete(ctx, externalStorageID, deleteBody)
```

The first two calls use the collection path /v1/organizations/external_storage. `New` is a POST that takes `anthropic.BetaOrganizationExternalStorageNewParams`, and `List` is a GET, so `page` holds a `*pagination.PageCursor[anthropic.BetaExternalStorage]`.

`Get`, `Update` and `Delete` share the path /v1/organizations/external_storage/{external_storage_id} and differ by HTTP method: GET, POST and DELETE respectively. Each of the three needs the ID string and a params struct.

Activation has a path of its own. `Activate` sends POST /v1/organizations/external_storage/{external_storage_id}/activate with an `anthropic.BetaOrganizationExternalStorageActivateParams` body.

When the developer writes one printing function for `*anthropic.BetaExternalStorage`, it accepts four of the results: `created`, `current`, `updated` and `active`. The value in `deleted` needs separate handling, because `Delete` returns `*anthropic.BetaDeletedExternalStorage`.